Hana administers a shared Linux host for a publishing company's developers. Out of habit she works as root and hops into other accounts when she needs to test something. She plans to do the same to confirm the machine is ready to contain Claude's shell commands.

For the Claude Desktop Code session sandbox, that shortcut isn't a valid test. The check that `bubblewrap` starts must be run while signed in as a user who runs sessions. Root doesn't count, and neither does switching to the user with `su` or `sudo`. After a real sign-in, she runs:

```bash
bwrap --unshare-user --unshare-net --dev-bind / / /bin/true
echo $?
```

Her host also maps logins to different SELinux users, so one pass isn't enough. She repeats the check as one login of each mapping, and installs `socat`, the sandbox's other package, only if every run exits with status 0.